A language-tutoring app has a request builder that names backup models inside each call and leaves the switch to the server. The developer is now pointing the app at Claude Models on Google Cloud (Google managed), which Google operates as part of Agent Platform, and wants to know whether that arrangement carries over.

It doesn't. The arrangement is server-side fallback, set through the `fallbacks` parameter, and Claude Models on Google Cloud (Google managed) doesn't support it. The replacement on this offering is the client-side fallback pattern, which puts the fallback on the application's side.

For the tutoring app, that means removing `fallbacks` from its Messages API requests and adopting client-side fallback instead. The backup models it names must use Agent Platform model IDs, such as `claude-sonnet-5-6` for Claude Sonnet 5.6 or `claude-haiku-4-5@20251001` for Claude Haiku 4.5.